Resuming a paused turn on the Claude Messages API can take more than re-sending the history. Suppose your hand-written Go tool loop gets a `pause_turn` stop, meaning a server-side tool reached its iteration limit, and a response so far has included a container. The resume request, and every request after it, then needs one more piece of data: the ID of that container.